**Q: Finance wants Claude Code spend split by team, and engineering leadership wants adoption numbers. Can one API feed both?**

Yes. The Claude Code Analytics API, part of the Admin API, returns daily aggregated usage metrics for Claude Code users, and both requests are common uses for it. For finance, you can monitor spending patterns and allocate costs by team or project, starting from the estimated cost that each record lists per model. For leadership, you can identify which teams and users get the most value from Claude Code and track individual and team productivity over time. The same data supports executive dashboards showing the impact on development velocity, plus concrete ROI metrics to justify and expand adoption internally. The API tracks only Claude Code usage on the Claude API.